**Which connectors can my scheduled task reach?**

*I asked Claude in a chat to send me a summary every Monday, and it set that up as a cloud task. Do I have to give it access to Slack and Gmail separately?*

No separate step is needed for apps you've already connected. When you create a Claude scheduled task from a conversation and it runs in the cloud, it can use the connectors on your account, which are your links to apps such as Slack or Gmail. The exception is any tool you turned off in the conversation where you created the task, because the task can't use that tool. Also check your approval settings: if a connector tool is set to **Always ask**, or your organization requires approval for it, the task may wait for your answer or finish without the tool.